`ant beta:sessions connect "$SESSION_ID"` opens the terminal chat view of a session, and it is also the last step in freeing workers on the self-hosted Claude Managed Agents Compose stack for development. The sequence runs in the terminal kept for `ant`. Press Ctrl+C to exit the chat, which leaves the session running, archive the sessions you don't use, and connect again:

```bash
ant beta:sessions archive --session-id <session-id>
ant beta:sessions connect "$SESSION_ID"
```

The tool call that was stalled finishes once a worker takes the session.